Samira's nightly script adds up how many working sessions called each of her company's Claude add-ons. One morning it crashes because a value she expected to be numeric arrived empty.

The field she reads in the Claude organization Analytics API is `distinct_session_plugin_used_count`, and its type is number or null. It appears in two objects, each covering a single plugin on a given day. In `AnalyticsPluginClaudeCodeMetrics` it is the number of distinct Claude Code sessions in which the plugin was invoked. In `AnalyticsPluginCoworkMetrics` it is the number of distinct Cowork sessions in which the plugin was invoked.

The value is null on aggregated rows where a distinct count cannot be computed:

```json
{ "distinct_session_plugin_used_count": null }
```

Samira's script should check for null and treat it as an unavailable count, since null does not mean zero sessions.